**I asked Claude how it would improve my list of experiments and the ideas were reasonable but bland. Why?**

That result is what AI Fluency for Scientists (beta), the Claude Academy course, tells learners to expect from vague feedback. It demonstrates the point with this prompt:

```
Show me the five experiments in my experiments file. Then tell me how you would improve these experiments.
```

The suggestions that come back are probably fine but generic. The course's explanation is that they are statistically the most likely improvements, and being likely does not make them the best ones. Its next step is to work out for yourself which experiment is weakest and tell Claude specifically what is wrong with it.